**Can Claude Duet work with my projects?**

*I keep most of my work in Claude projects, and they're all the classic kind. Will Claude Duet see every one of them, and can it send messages to them?*

Claude Duet can work with your projects, and you choose which ones it sees. Messaging has a restriction that applies to your case, though: Claude Duet can't message classic projects. Classic projects are the kind that exists alongside the new version of projects (beta). On Team and Enterprise plans where an owner has turned on that new version, you can create either kind, and turning off Project coordinator during creation produces a classic one.